A freelance web developer adds a database tool server to Claude Code with `claude mcp add`, expecting a plain confirmation. Instead the terminal prints something uncertain:

```text
MCP server "example" may not have been saved: /home/user/.claude.json could not be read to confirm the change (EACCES: permission denied, open '/home/user/.claude.json'). Run `claude mcp get example` to check, then add the server again if it is missing.
```

This message appears when `claude mcp add` or `claude mcp add-json` targets an MCP (Model Context Protocol) server in the `user` or `local` scope and Claude Code cannot read `~/.claude.json` back afterward to confirm the write. It does not mean the add failed. The entry may be on disk or it may be missing. The parentheses after `to confirm the change` carry the reason, here a permission error. She runs `claude mcp get example` to see which case she is in before adding the server again.